**May I rename or reorganize objects in our EFS bucket so they're easier to browse?**

*Nothing would be deleted, only moved into dated folders.*

Please don't. In a customer-owned bucket for Enterprise Frontier Safeguards (EFS, in beta), the existing contents must stay as they are, and moving or renaming objects changes them.

There is exactly one kind of write that your side may make: your team's response files. That permission applies only if the bucket receives Safety Cases, which people at your organization review under EFS. If the bucket doesn't receive Safety Cases, your team shouldn't write anything to it. Owning the bucket doesn't widen this rule, so put notes, exports and reorganized listings somewhere else.